`xhigh` is an effort level that Claude Code, Anthropic's agentic coding tool for the terminal, added for Claude Opus 4.7 in version 2.1.111. Effort levels tune speed against intelligence, and `xhigh` sits between `high` and `max`. The release made it available in three places: the `/effort` command, the `--effort` flag and the model picker. As of 2.1.111, models other than Opus 4.7 fall back to `high` when `xhigh` is chosen.